**`client.beta.sessions.create` and `client.beta.sessions.events.send` with a self-hosted environment**

In the Python SDK for Claude Managed Agents (beta), `client.beta.sessions.create` opens a session for an agent. When `environment_id` names a self-hosted environment, Anthropic queues the session for a worker process on your own infrastructure. `client.beta.sessions.events.send` then delivers the task as a `user.message` event. Here `agent_id` and `environment_id` hold your existing IDs:

```python
client = anthropic.Anthropic()

session = client.beta.sessions.create(
    agent=agent_id,
    environment_id=environment_id,
)

client.beta.sessions.events.send(
    session.id,
    events=[
        {
            "type": "user.message",
            "content": [{"type": "text", "text": "List the files in your working directory."}],
        },
    ],
)
```